**What's the layout of the deadline report from `/ip-legal:portfolio --report`?**

The report, produced by the portfolio skill in the ip-legal plugin of Anthropic's claude-for-legal repository, sorts assets into five sections:

- 🔴 lapsed or in grace
- ⏰ due within N days, where N is the report window
- 🟡 upcoming, meaning beyond 30 days but within N days
- 🌐 agent-managed, for assets handled by a foreign associate or outside counsel
- ❓ unknown, for assets whose deadline can't be computed

A summary follows these sections with three items: the total assets tracked, the number of deadlines in the window, and the date of the last audit.